A former warehouse supervisor has filed a claim over his dismissal, and a reporter has called about it. The staff attorney opening the file wonders which colleagues outside the legal team belong on it. The internal owners step of `/matter-intake`, a skill in the litigation-legal plugin (anthropics/claude-for-legal), draws stakeholders from the landscape part of the config file `~/.claude/plugins/config/claude-for-legal/litigation-legal/CLAUDE.md`.

The step lists a business lead, an HR partner if the matter is an employment one, a comms contact if there is reputational risk, the CISO if data or cyber is involved, and any others. For this claim, the HR partner and the comms contact apply alongside the business lead. The `matter.md` file then names the stakeholders and says why each is involved.